Adding one agent to the list that workflow runs can use, in Claude Managed Agents (beta), means sending the complete list, since a `predefined_agents` list sent through `agents.update()` takes the place of the stored list and isn't merged with it. Restoring a setting to its default works through a different signal: give the key the value `null`. That reset also reaches all the keys inside it. Both rules hold when the update sends the `multiagent_20261001` type to an agent whose `multiagent` block already has that type.